**Q: Which scikit-learn calls score the predictions in the Cookbook's Claude classification example? Any cleanup first?**

There are two calls, and one cleanup step comes before them. The Python `evaluate` function in the Claude Cookbook guide "Classification with Claude" (May 19, 2024) normalizes both the true labels and the predicted labels with `.strip()`, which removes leading and trailing whitespace. It then computes a classification report and a confusion matrix:

```python
from sklearn.metrics import classification_report, confusion_matrix

y_true = [label.strip() for label in y_true]
y_pred = [label.strip() for label in y_pred]

report = classification_report(y_true, y_pred, labels=labels, zero_division=1)
cm = confusion_matrix(y_true, y_pred, labels=labels)
print(report)
```

`labels` is the list of ticket categories taken from the training data. The printed report gives precision, recall, f1-score and support for each category, followed by accuracy and the macro and weighted averages.